# How to set up and check a change to the Claude Code base action

These steps apply to the base action in the anthropics/claude-code-action repository, the GitHub Action that runs Claude Code in workflows. The project uses the Bun runtime for development as well as for execution, and its development commands are Bun commands.

1. **Install the dependencies.**

   ```
   bun install
   ```

2. **Run the build/type check.** The TypeScript configuration is strict and includes Bun-specific settings.

   ```
   bun run typecheck
   ```

3. **Handle formatting.** The first command formats the code, and the second checks the formatting.

   ```
   bun run format
   bun run format:check
   ```

4. **Run the tests.** The bare command runs the tests. Adding a path narrows the run to one specific file, as the second line shows.

   ```
   bun test
   bun test test/prepare-prompt.test.ts
   ```

5. **Try the action itself on your machine.** Local testing relies on `act`, a tool that runs GitHub Actions workflows locally. The script `test-local.sh` automates the local testing setup. It has one stated prerequisite: the `ANTHROPIC_API_KEY` environment variable is required, so set it before starting.

   ```
   ./test-local.sh
   ```

Steps 4 and 5 check different things. The `bun test` commands run test files through Bun, whereas `./test-local.sh` is the command for testing the action locally.